The technical lead at a tutoring company wants people to be able to install their Zoom chat app through Zoom's authorization step, and he is looking for where that gets set up in code. In the Rivet getting-started pattern of the Zoom plugin, part of Anthropic's knowledge-work-plugins repository, OAuth installation is configured through the `installerOptions` object passed to the Zoom Rivet `TeamChatClient`. It holds two fields:

```javascript
installerOptions: {
  redirectUri: process.env.RIVET_REDIRECT_URI,
  stateStore: process.env.RIVET_STATE_STORE_SECRET,
},
```

`redirectUri` is read from the environment variable `RIVET_REDIRECT_URI`, and `stateStore` is read from `RIVET_STATE_STORE_SECRET`. He sets both variables and places the object alongside `clientId`, `clientSecret`, `webhooksSecretToken` and `port` in the constructor.